**I've built plenty of integrations with Linear and Notion, and I have working API keys for both. Can I reuse those keys to connect a Claude Managed Agents agent to their MCP servers?**

Typically not. Hosted MCP (Model Context Protocol) servers such as `mcp.linear.app` and `mcp.notion.com` usually require OAuth bearer tokens, not the native API keys you use with each service's REST API. MCP authentication and REST API authentication are different systems, even when the same company runs both, so a key that works for your REST calls tells you little about the MCP endpoint. For Managed Agents, get an OAuth bearer token for the MCP server, store it as an MCP credential in a vault (the credential store), and attach that vault through `vault_ids` when you create the session.